**Counting questions and metric changes**

Some questions engineers bring to an internal agent are about numbers: how many of something there are, or why a metric moved. To answer them, an "Ask the Company" agent in Claude Cowork can query the warehouse. The connector that provides this is Snowflake. Adding it is optional when setting up the agent, so the build does not require it.